**What should my Claude Code mod's render hook return when it has nothing to show yet?**

Beginner question. My spinner tweak says "tool calls: 0" at the start of a session, and I'd prefer the normal spinner until then.

**Answer:** Return `next(e)`. Passing the event on unchanged leaves the site as Claude Code draws it, and a `ui.render` hook often does this for some events and not others:

```javascript
let calls = 0 // another hook in the mod increments this

on('ui.render', { component: 'Spinner' }, async ($, e, next) => {
  if (calls === 0) return next(e)
  return next({ ...e, props: { ...e.props, suffix: ' · tool calls: ' + calls + '…' } })
})
```

Before the first tool call, the spinner reads `Thinking…`, as it does without the mod.